**`claude_survey_response_submitted`**

`claude_survey_response_submitted` is an activity in the Claude compliance activity feed (`GET /v1/compliance/activities`) recording that a member submitted their response to an in-app survey run by their organization. The `survey_id` field gives the tagged ID of the survey that was answered, such as "srvy_01HX...". The record omits the response content. A retried submission can produce more than one record for the same response.